Department heads at Oluwaseun's university complain that his monthly overview is unreadable, because every group appears as a long code like `rbac_group_012rppKaSVsmTo6NqRDXQXNF`. He has been keeping a hand-typed spreadsheet that translates codes into labels.

He can get the labels from the Claude API instead. The Get Compliance Group endpoint, `GET /v1/compliance/groups/{group_id}`, takes a group's tagged ID in the path and returns two readable strings among its fields. `name` is the group name, and `description` is the group description. This excerpt shows both:

```json
{
  "name": "Engineering Team",
  "description": "All members of the engineering organization"
}
```

For each code in the overview, Oluwaseun requests the group, prints `name` as the row heading and puts `description` beside it, which replaces the spreadsheet.